To stop quiz, translation, and link cards from appearing on phones, a Team admin uses the setting that already switches those cards off on the web. That web setting is the same one that turns off the cards on mobile, according to Anthropic's changelog. The option belongs to admins on the Team plan and applies to the Claude iPhone and Android apps.